Glue code is piling up in a screenwriting assistant. Claude's scene suggestions arrive in fragments, and the Java developer joins them in a `StringBuilder`, then tries to rebuild the complete reply object that the rest of the app expects.

`MessageAccumulator`, a helper in the Anthropic Java SDK at `com.anthropic.helpers.MessageAccumulator`, replaces that code. It records streamed events while they are processed and builds a `Message` similar to the one that the non-streaming API would have returned. Three calls are involved: `create()` makes the accumulator, `accumulate(event)` feeds it, and `message()` yields the result once the stream has ended.

```java
MessageAccumulator messageAccumulator = MessageAccumulator.create();

try (StreamResponse<RawMessageStreamEvent> streamResponse =
         client.messages().createStreaming(params)) {
    streamResponse.stream().forEach(event -> messageAccumulator.accumulate(event));
}

Message message = messageAccumulator.message();
```

`params` is the request's `MessageCreateParams`. The accumulator works with both synchronous and asynchronous streams.